**Question:** I figured I'd give web search a whitelist of sites and also a blacklist on top of it, just to be thorough. That works, right?

**Answer:** It doesn't. On the web search tool `web_search_20250305` in the Claude API beta Messages endpoint, `allowed_domains` and `blocked_domains` cannot be used together, so you have to pick one. With `allowed_domains`, only the domains you list are included in results. With `blocked_domains`, the domains you list never appear in results. Each is an optional array of strings.

To restrict results to one site:

```json
{"type": "web_search_20250305", "name": "web_search", "allowed_domains": ["example.com"]}
```

To keep one site out of results:

```json
{"type": "web_search_20250305", "name": "web_search", "blocked_domains": ["example.org"]}
```